A "restore original behavior" link is planned for each delegation option in a landscaping company's agent console. One teammate fears that sending an empty value will switch the option off instead of restoring it.

In Claude Managed Agents (beta), an empty value does what the link promises. Setting one entry to `null` inside an agent's `multiagent` block, which controls handing work to other agents, resets that setting to its default. It doesn't mean "off." For `workflows` the default is on, so this Python update turns dynamic workflows on:

```python
updated_agent = client.beta.agents.update(
    agent.id,
    multiagent={"type": "multiagent_20261001", "workflows": None},
)
```

The console should label the link accordingly and never use `None` as a disable switch for `workflows`. Passing `multiagent=None` is a different operation that clears the whole block.